**One error, four possible causes**

An engineering-metrics tool collects transcripts of sessions that run on users' machines, which the Compliance API calls local sessions. The developer wants to log a reason for each failed fetch, but every failure reads `Local session not found.`

That is how the API behaves. `GET /v1/compliance/apps/sessions/local/{session_id}` and `GET /v1/compliance/apps/sessions/local/{session_id}/messages` both return this single 404 `not_found_error` message without distinguishing the cause. It covers four cases:

- The ID is not a session in an organization the key can read, including IDs under another parent organization.
- The session never existed.
- Zero data retention is in effect for the session.
- All of the session's activity has aged past the retention period of the organization that ran it.

The tool cannot derive a reason from the body. It can check the ID against `GET /v1/compliance/apps/sessions/local`.